**Testing iMessage with Claude Code by messaging yourself**

A macOS Automation dialog asking if your terminal can control Messages shows up the first time Claude answers through the research preview iMessage channel in Claude Code, and the button to click is **OK**. To get to that first answer, pick up any device that is signed into your Apple ID, open Messages, and write to yourself. No access setup comes first, and the open session receives the message at once. This works because the channel exempts self-chat from its access control.